**A year of bug bounty reports and a fixed budget**

Kofi's team, verified by Anthropic for defensive security work, wants Claude Mythos 5 to categorize twelve months of bug bounty submissions. His estimate is 40 million input tokens and 4 million output tokens, and his plan to cut costs is to truncate each report.

The Batch API lowers the bill without trimming anything. Requests to Claude Mythos 5 sent through it receive a 50% discount, and the discount covers output as well as input. Base prices of $10 and $50 per million tokens become $5 and $25.

At base rates the job costs $400 for input plus $200 for output, $600 in total. Submitted through the Batch API with model ID `claude-mythos-5`, the same token counts come to $200 plus $100, or $300.